An oncologist designing a trial for patients with no other treatment left expects some to keep taking the drug after their tumors progress, and he is unsure how to write that up. The FDA Clinical Protocol Template in the clinical-trial-protocol skill of Anthropic's anthropics/healthcare repository addresses this in Section 6.1.2. It first asks for the starting dose and schedule of the study intervention and control product, including the maximum and minimum duration for participants who continue in the study. It then notes that in some oncology trials for participants with no available therapeutic alternatives, intervention continues even after disease progression. For that case it suggests considering alternative designs that let participants roll over to a continued treatment arm, with appropriate instructions to guide implementation. He weighs a rollover arm and drafts those instructions.